An application that lets callers pick a model needs a per-model check before it adds `speed: "fast"` to Messages API requests on Claude Models on Google Cloud (Anthropic managed). The field is safe for Claude Mythos 5.2, Claude Fable 5.2 and Claude Opus 5.5. Skip it for Claude Opus 4.6, where it produces a 400, and for Claude Opus 5, which offers fast mode only on the Claude API (Messages and Managed Agents). For any remaining model, fast mode is unconfirmed on this platform.